A training coordinator's company blocks labeled documents in Claude Desktop. She also uses Claude for PowerPoint and asks the help desk whether the same setting applies when she works on a labeled deck there.

It doesn't. The setting she has in mind is the `sensitivityLabels` list on the local Microsoft 365 connector in Claude Desktop. An administrator lists Microsoft Purview sensitivity labels by GUID, and the connector blocks files and email that carry them, with files checked from version 2.37337.1 and email from 5.1231.0.

That list doesn't block content in Claude for Excel, PowerPoint, Word, and Outlook. For those products, the administrator should follow the separate guidance titled "Block documents and email by sensitivity label." The help desk shouldn't tell her that the connector's list protects the deck in Claude for PowerPoint.